Leaving reasoning settings out of a Messages API request usually does not leave reasoning out. By default Claude thinks when a request calls for it, and the response omits the text of that work. The exception is any case where the default is off, and defaults vary by Claude model. In that case nothing happens until the request asks for it by setting `thinking`, using a value that the model accepts. A Python SDK request to Claude Opus 5.6 can set it with this argument:

```python
thinking={"type": "adaptive"}
```